`report_page_too_large` is an error code of the Claude API's legacy `GET /v1/organizations/cost_report` endpoint. It arrives with HTTP status 400, as the value of `error.details.error_code` in the response body. The code means that the requested page of the report has more usage than one page can hold. The remedy is to send a lower `limit`, the maximum number of time buckets per response, and page through the rest.

```bash
curl -G https://api.anthropic.com/v1/organizations/cost_report \
    -H 'anthropic-version: 2026-10-21' \
    -H "Authorization: Bearer $ANTHROPIC_API_KEY" \
    -d 'starting_at=2025-08-01T00:00:00Z' \
    -d 'limit=1'
```